**Q: So I added up token usage for all our teams in the Claude Enterprise per-user report and got a number bigger than the whole organization's usage. That's impossible, right? Is it a bug?**

It is expected behavior. When the legacy `GET /v1/organizations/analytics/user_usage_report` endpoint is grouped with `group_by[]=rbac_group_id`, a user who belongs to several RBAC groups (teams) contributes their full usage to each of those groups' rows. Usage is not divided among the groups, so someone in two teams is counted twice in your sum. The named-group rows overlap, and their sum can exceed the organization total. To get the true organization total, run the same query without `group_by[]`. As with any call to this endpoint, the API key needs the `read:analytics` scope.